Before pushing a catalog change that two hundred developers will pick up, Noor wants proof that her old-name-to-new-name mappings lead somewhere real. She has been tracing them by eye and suspects a typo.

Claude Code checks this for her. After editing the `renames` map, the top-level map in `marketplace.json` that sends former plugin names to current ones, she runs this in her shell:

```bash
claude plugin validate .
```

The command rejects a chain that cycles. It also rejects a chain that ends anywhere other than `null` (a removed plugin) or a name listed in `plugins`. The error has this form:

```
renames.<name>: chain does not resolve
```

Noor had mapped `formatter` to `code-formater`, a misspelling that matches no entry in `plugins`, so the check fails. She corrects the target to `code-formatter` and runs the command again before pushing.